`anthropic-sdk-rust`, the repository of Anthropic's Rust SDK at `https://github.com/anthropics/anthropic-sdk-rust`, ships runnable programs under `examples/` just as the other Anthropic SDK repositories do. Its collection has one gap. The refusal-fallback / `fallbacks` examples, which in the other repositories show client-side middleware registration, fallback state and the server-side `fallbacks` parameter, are not included in the Rust repository.